**`ant beta:worker run` posts the stop inside a sandbox**

`ant beta:worker run` is the CLI command that handles one claimed session and exits, and it posts the stop signal when the session's work ends. `handle_item()` (TypeScript: `handleItem()`; Go: `HandleItem()`) does the same from SDK code. Either one suits a per-session sandbox in self-hosted Claude Managed Agents (beta). When your work poller loop launches such a sandbox and continues, turn off `auto_stop` (TypeScript: `autoStop`; Go: `AutoStop`), and the worker in the sandbox must then post the stop.